No shell access and no redeploy are needed while a session of Anthropic's Minecraft workshop is under way. To start scoring at GO the presenter uses Open window, because scores outside an open window do not count; to freeze the board for the prize ceremony, Close window; between cohorts or sessions, Reset board; before a risky step, Download backup, and Restore if needed. The Connected bots table shows live who is up. All of these sit at `<EVENT_URL>/admin`, unlocked with `ADMIN_KEY`, in the admin panel of the Agent Battle event server (anthropics/cwc-workshops).